A chief technology officer at a ticketing startup is trimming her roadmap. She considers funding the move to newer encryption standards by pausing work on asset tracking and deployment automation, which look unrelated to her.

Michael Moore, Anthropic's Cybersecurity Lead, treats them as connected. In the December 18, 2026 article "Seven security projects for defenders to start now," he says the post-quantum cryptography (PQC) migration depends on the other projects he describes. He names three things that make the migration shorter: a good inventory, automated certificate and key rotation, and a fast, safe path to production. The other six projects are observability, estate map, resilience, patching, security review, and incident response. By Moore's account, the CTO would be pausing work that shortens the PQC migration she wants to fund.